**Q: Claude Code keeps declaring victory too early. Is there a way to make it continue until the work really meets my bar?**

Use `/goal`, which sets a completion condition. You describe what "done" looks like, and Claude keeps working across turns until a fast evaluator confirms the condition is met. It doesn't stop the first time it thinks it has finished. One constraint affects how you word the condition: the evaluator reads only the transcript. Your condition therefore has to be checkable from output Claude actually produces, such as the results of a test run:

```
/goal all tests in src/billing pass, and the type checker reports zero errors
```